**Why one `sh -c` cleanup is flagged and its twin is not**

Two nearly identical removals get different results in Claude Code. The form `sh -c 'rm -rf "$1"/*' _ {}` passes unflagged, because it is single-quoted and binds `$1` to a real value. The double-quoted version does not pass:

```bash
find . -name '*.tmp' -exec sh -c "rm -rf \"$1\"/*" _ {} \;
```

Here the outer shell substitutes `$1` before the inner shell sees the script, so every match that `find` produces runs a deletion starting at the filesystem root. Claude Code classes this as a critical-path removal, its term for an `rm` or `rmdir` aimed at a protected directory.